Hikers chatting with a trail-planning app often add a request while the agent is still fetching weather data. The app bundles their words with the fetched data, and its developer wonders whether that gives `claude-opus-5-6` a new token allowance.

Under task budgets (beta, header `task-budgets-2026-03-13`), the answer turns on `tool_result` blocks. A user message that contains them continues the current turn and its budget, even when it adds new content:

```json
{
  "role": "user",
  "content": [
    { "type": "tool_result", "tool_use_id": "toolu_01", "content": "<forecast output>" },
    { "type": "text", "text": "Also look for campsites." }
  ]
}
```

The client is resolving tool calls that belong to the turn, so nothing resets. A user message with no tool results starts a new turn with a fresh budget. Today, though, the countdown still counts earlier turns' history while it remains in the context.